**Q: I'm a new admin and can't find the organization-wide switches for web search or dictation in the Claude Science desktop app. What can I actually control?**

Those switches don't exist. The Claude Science desktop app has no organization setting for web search, dictation, or telemetry.

Organization settings do cover these areas:

- connectors
- skills
- the sandbox network allowlist
- SSH hosts
- Modal
- model endpoints
- memory
- access to previously saved Claude Science work

Telemetry can be turned off another way, through device configuration. Also keep the app's status in mind: access to the standalone app ended on December 16, 2026 (January 8, 2027 for Enterprise), and Claude Science is now in Claude.